**I assumed I'd reuse my `Authorization: Bearer` API key header to download Message Batch results on Claude Platform on AWS. Is that how auth works there?**

Anthropic's example for Claude Platform on AWS doesn't use that header. It signs the request with AWS SigV4, for the service name `aws-external-anthropic`, using AWS credentials:

```bash
curl https://aws-external-anthropic.$AWS_REGION.api.aws/v1/messages/batches/$MESSAGE_BATCH_ID/results \
    -H 'anthropic-version: 2026-10-21' \
    --aws-sigv4 "aws:amz:$AWS_REGION:aws-external-anthropic" \
    --user "$AWS_ACCESS_KEY_ID:$AWS_SECRET_ACCESS_KEY" \
    -H "x-amz-security-token: $AWS_SESSION_TOKEN" \
    -H "anthropic-workspace-id: $ANTHROPIC_AWS_WORKSPACE_ID"
```

The `--aws-sigv4` option names the region and the service. The `--user` option supplies the AWS access key ID and secret access key, joined by a colon. The session token travels separately, in the `x-amz-security-token` header. The bearer API key form you had in mind is what the Claude API example at `api.anthropic.com` uses.